A parcel-tracking assistant injects live delivery updates into its chats with Claude. The developer's TypeScript helper pushes each update into the conversation array whenever it arrives: sometimes first, sometimes between two customer messages.

These updates are mid-conversation system messages, entries with `role: "system"` inside `messages`, and the Claude API restricts their position on the models that support them. Such a message must follow a user message, or an `assistant` message that ends in server-tool use. It must also be the last entry in `messages` or be followed by an `assistant` turn. It cannot be `messages[0]`.

An update placed first breaks the last rule, and one placed between two user messages breaks the second. This ordering is valid:

```typescript
messages: [
  { role: "user", content: "Where is my parcel?" },
  { role: "system", content: "Status update: out for delivery." },
],
```